A technology journalist assembling a timeline wants to name a point at which a real company's automated assistants stopped quitting in the middle of long jobs. Anthropic's case study of Jane Street, a global trading firm, supplies one. When Jane Street adopted Claude 3.7 Sonnet, it saw a step-change in how its AI agents performed on long, multi-step tasks. In concrete terms, the agents could carry a task from start to finish, without stopping partway through and without needing rework. The shift mattered because the firm's developers had struggled for years to build agents that could finish research tasks alone across large datasets, with early attempts the case study describes as frustrating and inconsistent.